**Decision guide: valuation review or deal work in the Valuation Reviewer plugin**

The Valuation Reviewer plugin in the Claude marketplace holds parts for reviewing a fund's valuations and parts for evaluating a private equity (PE) deal. The question being asked decides which part fits.

*Is the job a quarter-end review of a fund's portfolio valuations?* Use the valuation-reviewer component. It takes in valuation packages from the GP (general partner) for a fund, puts them through the valuation template, and stages reporting for LPs (limited partners). Quarter-end portfolio valuation review is its intended use.

*Is the job underwriting a deal?* The valuation-reviewer component is the wrong choice, because its description explicitly excludes deal-time underwriting.

*Is the job a quick view of how returns shift as assumptions change?* Use the returns-analysis skill. It builds quick sensitivity tables for PE deal evaluation, expressed in IRR (internal rate of return) and MOIC (multiple on invested capital). The scenarios it models span five variables: entry multiple, leverage, exit multiple, growth and hold period.

*Is the job a document for deal approval?* Use the ic-memo skill. IC stands for investment committee, and this skill drafts a structured investment committee memo for PE deal approval. It draws together three kinds of material, namely due diligence findings, financial analysis and deal terms, and synthesizes them into a professional IC-ready document.